# Regression tests to run before pointing a client at Claude Fable 5.2

Each test below sends a Messages API request to `claude-fable-5-2` on the Claude API and asserts a failure. Together they record what the client must stop sending.

| Test | Request contains | Expected result | Reason |
| --- | --- | --- | --- |
| 1 | `thinking: {"type": "enabled"}` with `budget_tokens` | 400 | Adaptive thinking is always on |
| 2 | `thinking: {"type": "disabled"}` | 400 | Adaptive thinking is always on |
| 3 | `tool_choice: {"type": "any"}` | 400 `invalid_request_error` | No forced tool use |
| 4 | `tool_choice: {"type": "tool", "name": "..."}` | 400 `invalid_request_error` | No forced tool use |
| 5 | A `computer_20251124` tool | 400 `invalid_request_error` | Computer use goes through `computer_toolset_20260801` |
| 6 | Earlier thinking blocks, after the advisor's `model` changed | 400 | Failed prefix check |

**Tests 1 to 4** reveal new breakage only for some origins. All four matter for a client built on Claude Opus 5 or an earlier Claude Opus model. From Claude Fable 5 or Claude Mythos 5, only 3 and 4 are new. From Claude Fable 5.1, Claude Mythos 5.1, Claude Opus 5.6, or Claude Opus 5.5, neither rule changes.

**Test 5** succeeds on Claude Fable 5.1 with the `computer-use-2025-11-24` beta header. It fails on Claude Fable 5.2 and Claude Mythos 5.2 everywhere except Amazon Bedrock. All three models accept the toolset.

**Test 6** applies to the advisor tool (beta), on Claude Mythos 5.2 too. The prefix check detects changes ahead of a thinking block, and the advisor's `model` lives in `tools`. The request passes in a new conversation, or with `thinking.block_binding.prefix_mismatch_behavior` set to `"drop_block"` under the `thinking-binding-controls-2026-08-01` beta header.